An architecture firm's agent needs a 3D render that takes far longer than the roughly 5-minute `bash` limit. The workaround is to launch the renderer with `&` and return at once. Some renders finish, and others stop partway.

In a cloud environment, Claude Managed Agents with async tools (beta, header `managed-agents-2026-04-01`) handles a leftover background process loosely. The process can survive the call's timeout, and it can survive an interrupt, so interrupting the agent may leave the renderer going. It doesn't hold the thread in `running` status, which means an idle thread says nothing about whether the render is done.

Its survival isn't assured. If a few minutes pass with no calls reaching the sandbox, the process can stop, and having a script open doesn't prevent that. Verify the output file before treating the render as complete.